# Starting the server alone after a database swap

In self-hosted Claude Managed Agents, restoring a backup replaces the live database with an earlier copy and runs the release that the copy came from, called the old release. Agents, environments, vault credentials and sessions all return to the state they had in the backup, and an operator has to repeat whatever changed afterward. An agent that someone archived after the backup, for instance, must be archived a second time.

That cleanup is why the server comes up first without its sandboxes: the restored records get corrected before sandboxes run again. When the old release is earlier than 0.16.0, its earlier service and command names apply from this step onward.

Check one setting before the first start. If the encryption key was rotated since the backup, the server's Secret (Kubernetes) or `.env` (Docker Compose) must carry two keys. `CMA_STORE__CREDENTIALS_ENCRYPTION_KEY` takes the newest key, and `CMA_STORE__CREDENTIALS_ENCRYPTION_KEYS_RETIRING` takes the key that the server had when the backup was taken.

On Kubernetes, deploy only the server chart from the top directory of the old release's archive:

```bash
helm upgrade cma-server kubernetes/server/chart --namespace cma-server -f cma-server-values.yaml --wait
```

Autoscaled deployments are an exception. The usual `helm upgrade` leaves stopped servers stopped there, and a separate two-step procedure for autoscaled servers starts them.

On Docker Compose, name only the server's service:

```bash
docker compose up --build -d cma-server
```

A stack that uses `docker-compose.scale.yml` also needs its load balancer, so append `lb` to that command.